**Reading and changing the Claude Code managed settings configuration**

No ID is needed to read the configuration of an organization's Claude Code managed settings: a GET to /v1/organizations/claude_code/managed_settings/configuration is enough. Changes go to the same URL as a POST. In the Anthropic Python SDK these beta operations are `configuration.retrieve()`, which takes nothing, and `configuration.update(**params)`. The result in both cases has the type `BetaClaudeCodeManagedSettingsConfiguration`.

```python
configuration = client.beta.organization.claude_code.managed_settings.configuration
current = configuration.retrieve()
changed = configuration.update(**params)
```